Changing the size of an embedded Zoom meeting dynamically takes two style assignments on the element that contains it. Setting a new width and a new height on that element is the whole operation:

```javascript
document.getElementById('meetingSDKElement').style.width = '1200px';
document.getElementById('meetingSDKElement').style.height = '800px';
```

This works because the meeting UI takes its size from its container, which is how the Component View skill in the Zoom plugin describes dynamic resizing for Zoom Meeting SDK Web Component View.